A theater's rehearsal-scheduling helper uses Claude Opus 5.5 on Amazon Bedrock, with custom code that retries refusals on another model at a reduced caching cost. A colleague proposes pointing the same setup at bedrock-runtime and leaving the model alone.

The reduced cost comes from fallback credit, a Messages API beta, and the two Amazon Bedrock offerings have model lists with nothing in common:

| Platform | Models with the fallback credit beta |
| --- | --- |
| Amazon Bedrock | Claude Fable 5.1, Claude Fable 5, Claude Mythos 5.1, Claude Opus 5.5, Claude Opus 5, Claude Sonnet 5.5 |
| Amazon Bedrock (bedrock-runtime) | Claude Fable 5.2, Claude Opus 5.6, Claude Sonnet 5.6 |

Claude Opus 5.5 appears only in the first row. On bedrock-runtime, the listed Opus model is Claude Opus 5.6. Both offerings accept the `fallback-credit-2026-07-01` beta, and on both the token is bound to your caller identity.